A matter rated medium risk or above with no outside firm assigned is something Claude is instructed to flag during intake. When a firm is assigned, the record holds its name, the lead partner, the authorized budget and who approved it, and whether the engagement letter is `signed`, `pending` or `none`. The lead partner's email is collected too, so that `/oc-status` can draft status requests. These items make up the outside counsel step of `/matter-intake` in the litigation-legal plugin of anthropics/claude-for-legal.